**`SubagentStop`, `SubagentStart` and `tool_use_id` in Claude Code hooks**

`SubagentStop` hooks in Claude Code gained two fields, `agent_id` and `agent_transcript_path`, in version 2.0.42 on November 15, 2025. `SubagentStart` followed as a new hook event in version 2.0.43 on November 18, 2025. The `tool_use_id` field also dates from 2.0.43, which added it to two hook input types: `PreToolUseHookInput` and `PostToolUseHookInput`.